# Design note: moving a prefilled XML report to a Claude 4.6 or later model

**Current design.** A reporting job calls the Claude API on a model that supports prefilling. Its user turn says "Structure the report like this:" and supplies a complete XML template. Placeholder values show what belongs in each element, and `...` marks elements that repeat. An excerpt:

```xml
<report>
    <summary>
        <metric name="total_revenue">$0.00</metric>
        <metric name="units_sold">0</metric>
    </summary>
    <top_products>
        <product>
            <name>Product Name</name>
            <units>0</units>
        </product>
        ...
    </top_products>
</report>
```

The job also prefills, meaning that it writes the start of the `Assistant` turn itself. The prefill skips Claude's friendly preamble and enforces the structure:

```xml
<report>
    <summary>
        <metric name=
```

On a model that supports prefilling, the response resumes at the point where that text stops, for instance `"total_revenue">$842,567.00</metric>`. The opening tags are not repeated, so the job joins the prefill and the response to get the whole document.

**Constraint.** Claude 4.6 and later models do not support prefilling, and neither does Claude Mythos Preview. The prefilled turn cannot move to those models.

**Replacement options.** There are two: structured outputs on models that support it, or instructions in the system prompt.

**Decision.** The report stays in XML, so this design takes the system prompt route. The template remains in the user turn, the prefilled `Assistant` turn is removed, and a system prompt instruction asks for the report alone, beginning at `<report>`. The joining step is deleted as well, because no prefill exists to attach. If the team later converts the report to JSON that follows a schema, structured outputs becomes the tool to use.